More than 35 features of the Zoom Windows Meeting SDK can be built with a single recipe, according to the Zoom plugin's Windows documentation. The recipe has three steps in a fixed order:

1. Get controller
2. Implement event listener
3. Register and use

This claim appears as the "Key Insight" of zoom-meeting-sdk-windows, a skill in the partner-built Zoom plugin for Claude that is published in the anthropics/knowledge-work-plugins repository on GitHub.